**Logging input tokens by price tier**

With prompt caching in the Claude API, input tokens fall into three price tiers. Uncached tokens cost the full rate, tokens stored into the cache cost about 1.25x, and tokens fetched from the cache cost less, by an amount that depends on the model. A usage log needs one column for each. In that order, the counts are `input_tokens`, `cache_creation_input_tokens` and `cache_read_input_tokens`, all on `response.usage` of a TypeScript `client.messages.create` result:

```typescript
console.log({
  uncached: response.usage.input_tokens,
  written: response.usage.cache_creation_input_tokens,
  read: response.usage.cache_read_input_tokens,
});
```